The performance-report skill of Anthropic's Marketing plugin ends its funnel-stage framework with Retention, which follows Awareness, Interest, Consideration and Conversion. Retention has two problem signals: high churn and low repeat engagement. The skill lists four optimization levers, or areas to change, for this stage: onboarding, email nurture, product experience and support.